**Q: Which claude-for-legal template keeps an eye on new regulations, and what do I send it to start a check?**

That is `reg-monitor`, the Claude Managed Agent template in anthropics/claude-for-legal that matches the regulatory-legal plugin. It watches regulatory feeds, listed as the Federal Register, agency RSS and TR. Its steering event, the instruction sent to the agent's session, takes a date and a materiality threshold:

```
Check feeds as-of <date>, materiality: <threshold>
```

Three leaf workers (subagents) carry out the job: feed-reader, materiality-filter and digest-writer. Of these, digest-writer is the only one with `Write`. As with the repository's other templates, `reg-monitor` is a starting point that needs adapting to your systems.